**Retrying a denial**

If automation sends a denial for a member's request for a higher spend limit and then sends it again, the second call succeeds. It gets status 200 and the same request record that already exists in `denied` status. This repeat-safe behavior is what the Claude Enterprise Admin API (public beta, Enterprise organizations with usage credits turned on) means by making the `/deny` action on `spend_limit_increase_requests` idempotent on denied. It doesn't extend to approved requests, where a deny attempt fails with 400.